**Foundation Models framework support for Claude**

Foundation Models framework support for Claude is an integration that Anthropic announced on June 8, 2026. It is delivered as a new Swift package that lets Apple developers use Apple's Foundation Models framework, Apple's way of reaching models natively from Swift, to call Claude for more complex workflows. In the announcement, Anthropic said that the support would be available the following day.